An engineering manager let a group try splitting a large refactor across several Claude Code instances working together, each planning before it edited. Token usage for that week came in far above a normal week.

The group was using agent teams, which spawn multiple Claude Code instances called teammates. When teammates run in plan mode, agent teams use approximately 7x more tokens than standard sessions. The reason is structural: each teammate maintains its own context window and runs as a separate Claude instance.

To limit per-teammate token usage, the manager should have the group keep team tasks small and self-contained. Keeping teams small also helps, since usage scales with the number of active teammates and how long each runs. So does keeping spawn prompts focused, because everything in a spawn prompt adds to a teammate's context from the start.